A developer tuning a support-ticket router on the Claude API wants some cases for improving the prompt and others held back to check the result. His plan is to sort by baseline score and tune on the bottom half.

When an eval will be hillclimbed (improved through repeated rounds of change and re-scoring) with a train/test split, the split must be drawn at random and never by baseline score. Train and test need to be the same population, so that a gain on train has a reason to carry over to the held-out test set.

The random draw is stratified by `tags[0]`, the first tag on each case. If that tag holds a ticket category such as billing or shipping, he samples randomly within each category, so both sets get a similar mix. Baseline scores play no part in assigning a case.